To hand pieces of a large job to parallel agents, the main agent needs a way to submit a list of prompts and get the results back. Anthropic's orchestration mode example (Claude API, Python SDK, model `claude-opus-5-6`) builds a session-level mode for such fan-out and meets this need with one required input: an array of strings, each an independent subtask prompt.

```python
"subtasks": {
    "type": "array",
    "items": {"type": "string"},
    "description": "Independent subtask prompts to run as parallel agents",
}
```

That `subtasks` array is the only property of the example's custom tool named `Workflow`, which runs the prompts as parallel agents and gathers their output.